**Q: Our marketing requests bounce around forever because something's always missing. How did Cyera deal with that in Asana?**

Cyera's marketing team had the same problem, according to Anthropic's Claude Enterprise case study. Its Asana tickets and requests were reviewed in a weekly meeting that ran an hour or more, and they bounced back and forth when a Figma file or a URL was missing. Now every member of the team has an Asana agent. Gatekeeper agents catch the missing pieces before a ticket is submitted, and the marketer who runs the review has an agent that polls the rest to keep everything current. Joe Tustin, Cyera's Principal Technologist for Applied AI, estimated the effect on that marketer: "It saved her maybe 12 hours a week, which is insane."